A newsroom runs a mix of Claude versions: Claude Opus 4.6 for fact summaries, Claude Sonnet 4.6 for headlines and Claude Opus 5.5 for a research agent. An editor-developer wants one thoroughness setting in their shared library and plans separate allowlists for direct calls and hosted agents.

On the Claude API one list is enough. The effort parameter, which trades response thoroughness against token use, is supported on the same models in the Messages API and in Managed Agents. In the Opus family those are Claude Opus 5.6, 5.5, 5, 4.8, 4.7, 4.6 and 4.5. In the Sonnet family they are Claude Sonnet 5.6, 5.5, 5 and 4.6. All three newsroom models qualify.

The library sends `output_config.effort` on Messages API requests and sets `effort` on an agent's model object. Other platforms, such as Amazon Bedrock, have their own model lists.